**`get_current_datetime` and `add_duration_to_datetime`: a two-tool example**

`get_current_datetime` and `add_duration_to_datetime` are two example tools that show multi-turn tool use with the Claude API. When a user asks "What day is 103 days from today?", Claude first replies with a tool use block, which is a request to run a tool, for `get_current_datetime`. The application's server calls that function and returns the result. Claude then requests `add_duration_to_datetime`, the server runs it and sends back the result, and Claude has enough information to give the final answer.